**Freezing a helper agent at a known version, or delegating to oneself**

To keep a subagent or workflow agent on a version you trust while that agent keeps changing, write the number literally, as in `{ agent = { id = anthropic_beta_agent.researcher.id, version = 2 } }`. The entry then stays on version 2. To let the agent hand work to copies of itself, add `{ self = {} }`. With the Anthropic Terraform provider, these entries go in the agent's `multiagent` settings, in the lists named `subagents.enabled.predefined_agents` and `workflows.enabled.predefined_agents`.